The Messages API returns a 403 error when an agent's script calls it from a Claude Managed Agents (beta) cloud sandbox with `limited` networking, using a key from the company's second Claude organization. The error message is:

```text
Access restricted by network policy. Contact IT Administrator.
```

The failure happens even though the key is valid and `api.anthropic.com` is an allowed host. It is tied to a date: the API accepts this call before December 14, 2026, so the call should leave the sandbox before then.